# Troubleshooting: MCP calls fail with a `wag` credential

This entry covers Claude Managed Agents sessions that use workload authorization grants (WAG, beta). With WAG, Anthropic signs a grant identifying the agent and trades it for an access token at the MCP server's authorization server.

**The turn ran, but the server's tools were missing.** Look for a `session.error` event. A failure while connecting to the server doesn't stop the turn, which proceeds without those tools. The error type gives the cause:

| Error type | Cause |
| --- | --- |
| `mcp_authentication_failed_error` | The grant or the token was refused |
| `mcp_connection_failed_error` | The token endpoint is unavailable |

**A tool result has `is_error` set.** If no valid token can be obtained during a tool call, or the MCP server rejects the token at that point, the error arrives in an `agent.mcp_tool_result` event with that field set.

**Calls that need new tokens fail for a short period.** Your organization may have passed the per-minute limit on grants that Anthropic signs. Such calls keep failing until the next minute.

**The refusal was fixed, but retries still fail.** Another message to the session is how you retry. However, a refused grant causes Anthropic to back off before it sends the next one, and the backoff covers new sessions too. To have a token requested immediately, replace the credential:

1. Write down the credential's current values. An archived `wag` credential shows no value for `scope`, `aud_tenant` or `issuer`.
2. Archive or delete the credential.
3. Create a new one.

The same three steps are needed to correct any field in `auth`, since only `display_name` and `metadata` can be updated in place.